Deleting data, sending a message and calling an external API share a trait: each is hard to undo. In a Claude API agent, that low reversibility is a useful sign that the action can be gated behind user confirmation. Gating is difficult when the action arrives as a shell string such as `bash -c "curl -X POST ..."`. It is simple when the action has its own name, as `send_email` does, which is why actions needing a gate are natural candidates for dedicated tools.